The OilPriceAPI MCP server, a plugin in the Claude marketplace, is not limited to live spot prices. Its listing adds seven further offerings: historical data, futures curves, refining spreads, rig counts, OPEC production, price alerts and multi-commodity market briefs. All seven come from the same plugin that supplies the spot prices.